An account on the company's domain is not enough by itself at the Specialized Access level of Anthropic's Cyber Verification Program. The identity also has to be federated through the customer's single sign-on, so a non-federated account is ruled out along with personal and webmail ones. Red Team Access differs here: its account rule names the customer's domain and does not mention single sign-on. For Specialized Access, this requirement on Approved Users (the people approved under the grant) is named Single Sign-On and Organization Accounts.